Tomás is preparing a hotel-operations exercise for a room of directors. He has invented guests, bookings and complaints in a spreadsheet, and he is unsure what form the agent's tools expect them in.

His exercise is a new breakout in anthropics/agent-sdk-workshop, the workshop repo for the Python Claude Agent SDK, where a breakout is a use case that attendees build from pre-built tools and sub-agents. A new breakout needs mock data written as JSON, and that JSON has to match the shapes described in `freeform/data/README.md`. Tomás therefore reads those shapes first and rewrites his spreadsheet rows as JSON that follows them.

JSON is the format because every tool in the repo is backed by static JSON files. The workshop uses no external APIs and has no network dependency beyond the Claude API itself. Writing the data is the second step, right after copying `extend/_template/`.